**Switching to a smaller model without losing citations**

*Our prototype runs on `claude-opus-5-6` and returns the document passages behind each answer. If we move to a Haiku or Sonnet model, does that stop working?*

It keeps working. The Claude API feature you are using is called citations: Claude's response includes the exact passages from your documents that support each claim. Citations are available on every model, and their Messages API status is Available for all models. The supported list includes `claude-haiku-5-5`, `claude-haiku-4-5-20251001`, `claude-sonnet-5-6` and `claude-sonnet-4-6`, along with `claude-opus-5-6`. Change the `model` value and leave `"citations": {"enabled": True}` (Python syntax) on your `document` blocks. The limit to remember concerns the API, since citations are not available in Claude Managed Agents.